**Which field failed decides who fixes it**

Question: `already_registered` came back on attach. I started building a replacement S3 bucket, then noticed the failure is for `transcripts_storage`. Keep going?

Answer: Stop and contact your Anthropic account team. On the Admin API request that attaches External Storage (customer-owned storage for Enterprise Frontier Safeguards, in beta) to a workspace, the remedy follows the field. For `transcripts_storage`, or when the error says storage can't be attached for transcripts yet, the account team is the route. For `safeguards_storage` on Amazon S3, use the activation fix. If another organization has used the AWS account, confirm the setup file was deployed for this bucket and activate again. If that fails, or no other organization has used the account, register a newly named bucket with its own key and roles.